**Answering an ownership question without leaving the chat**

Halfway through drafting a memo in Claude, a paralegal named Devika realizes she needs one detail from her firm's records in Ontra. Her usual routine is to open another window, find the record, copy it and come back, and she loses her place in the draft every time.

The Ontra plugin in the Claude marketplace is meant for this. Its tagline reads "Query your Ontra data directly from any AI tool." Behind the plugin is the Ontra MCP Server, which lets a person query Ontra data directly from Claude and from other AI tools, so there is no need to switch between applications. Devika can use the "Add to Claude" button on Ontra's marketplace listing, then put her question about the Ontra record in the same Claude conversation where she is writing.